**Q: When Cox Communications went into AI, was it mainly chasing savings or something else? I'm curious what the executives actually wanted.**

Cost was on the list, but it did not come first. A June 29, 2026 Claude case study says Cox's leadership set three priorities: revenue growth, customer experience and cost. Growth ranked highest and was the hardest to deliver. Sarah Kim, Head of Marketing for Cox Business, explained the problem: "The one-to-many marketing approach was no longer delivering the growth we needed." One-to-many meant pushing the same broad campaigns to everyone. Kim said Cox had to move to a more targeted, personalized approach, and that AI became essential to operationalize and scale this new go-to-market model across marketing and sales.